**Undo, then a surprise screen change**

Sofia writes her Claude Code prompts with vim editor mode on. She typed a sentence, changed her mind, pressed `u` until the prompt was blank, and then brushed the left arrow. Her conversation was instantly replaced by the list of background sessions.

Pressing `←` on an empty prompt is the gesture that switches to agent view, Claude Code's research-preview screen for background sessions. A confirmation already guarded that key after deleting text or moving through prompt history, but undo was not covered. Claude Code v2.1.221 closed the gap: with vim editor mode on, a `←` pressed right after undoing the prompt back to empty with `u` asked for that same confirmation and switched only on the second press. Before v2.1.221 the press switched immediately. On a release from v2.1.221 onward, Sofia presses `←` again only when she means to leave.